Getting a tool argument into an HTTP header takes work from both kinds of MCP SDK. The tool author needs a way to flag the parameter, so server SDKs are expected to offer an attribute, decorator or similar mechanism that applies `x-mcp-header`. The caller then has to pull out the value and encode it for a header, for example wrapping non-ASCII text as `=?base64?...?=`, and client SDKs carry that job. Both duties are implementation requirements of SEP-2243 (Streamable HTTP transport, created 2026-02-04).